**When a virtual background fails in a Zoom web meeting**

A virtual background that does not work in an embedded Zoom web meeting calls for checking two things: that SharedArrayBuffer is enabled, and that the browser is Chrome or Edge. Safari, iOS and Android users are listed as having no virtual background support at all. Firefox is a case where the guidance differs, since it is marked as supported alongside Chrome and Edge in the browser matrix but is not named in the troubleshooting fix. Both tables belong to the zoom-meeting-sdk-web skill, the partner-built Zoom plugin's guide to the Zoom Meeting SDK for Web.